After renaming one of his automation scripts, Jonas, a freelance developer working for a property manager, clicks a chat button and sees only "not found". He then searches the project folder to learn which names still exist.

The email-agent demo in the anthropics/claude-agent-sdk-demos repository addresses this in its Actions Specification (v2). Each one-click action is instantiated from a template, a user-specific pattern identified by an ID. When the requested template doesn't exist, the TypeScript code returns a failed result that names the missing ID and lists the valid ones:

```typescript
if (!template) {
  return {
    success: false,
    message: `Template "${templateId}" not found. Available templates: ${availableIds.join(", ")}`
  };
}
```

With this check in place, Jonas sees the requested `templateId` beside a comma-separated list of the available template IDs, and he can spot the mismatch from the message alone.